`/v1/messages/batches` is the endpoint of Claude's Message Batches API, which processes groups of Messages requests asynchronously at half the standard price. Under HIPAA (the Health Insurance Portability and Accountability Act), its data handling status is "Not eligible." The endpoint has the same status for zero data retention. Although batch processing is available on every Claude model, broad model support does not bring HIPAA coverage with it.